**Meeting minutes: architecture review of Claude for Foundation Models**

*Item 1: what the package is.* Mei explained that Claude for Foundation Models is a Swift package, currently in beta, targeting the server-side language model API in Apple's OS 27 betas. It conforms Claude to the `LanguageModel` protocol of the Foundation Models framework, which makes Claude available there as a server-side language model. The group agreed that it suits the visionOS app, which is already built on that framework.

*Item 2: reuse elsewhere.* Daniel asked whether the package could serve as the company's general Messages API client. It cannot, because its public surface is limited to the provider conformance and the types that configure it and report on it. `ClaudeLanguageModel`, `ClaudeModel`, `AuthMode`, `ClaudeServerTool` and `ClaudeServerToolActivity` are examples. The reporting service, written in another language, will use one of the Client SDKs for direct Messages API access.

*Item 3: model coverage.* The supported models (beta on the Claude API) were entered into the record: `claude-fable-5-2`, `claude-mythos-5-2`, `claude-fable-5-1`, `claude-mythos-5-1`, `claude-fable-5`, `claude-mythos-5`, `claude-mythos-preview`, `claude-opus-5-6`, `claude-opus-5-5`, `claude-opus-5`, `claude-sonnet-5-6`, `claude-sonnet-5-5`, `claude-sonnet-5`, `claude-haiku-5-5`, `claude-haiku-4-5-20251001`, `claude-opus-4-8`, `claude-opus-4-7`, `claude-opus-4-6`, `claude-sonnet-4-6` and `claude-opus-4-5-20251101`.

*Item 4: adopting future models.* Aylin raised the case of a model ID with no compiled-in constant. New models receive their `ClaudeModel` constants in package releases, and looking at `ClaudeModel` in Xcode shows which constants exist at the moment. When an ID is missing, the developer constructs a `ClaudeModel` and declares its capabilities explicitly.

*Actions.* Mei will prototype the visionOS feature with the package. Daniel will choose a Client SDK for the reporting service.